To check an API, a user might ask Claude, "Verify that the method HttpClient.GetStringAsync exists in .NET 8". For example code, the request could be "Show me code samples for the Azure Blob Storage SDK in C#". A guide can be located with "Find the quickstart guide for Azure Functions in Python", and a concept explored with "How does Cosmos DB partitioning work?" These four prompts are the suggested examples in the marketplace listing for the Microsoft Docs plugin.